**Compaction and the rolling buffer together**

Compaction (summarizing the conversation) and the cache-aware rolling buffer (replacing old screenshots with placeholders in batches) are complementary, Anthropic says in its May 13, 2026 article on computer and browser use with Claude. The rolling buffer runs turn to turn and keeps token growth manageable. Compaction runs occasionally and reclaims the rest of the context window without losing earlier context. Every compaction event is a cache invalidation by design, so it should happen rarely, not every few turns.